**Q: Nervous about upgrading one of my classic Claude projects. Do I have to, and can I undo it?**

You don't have to. Moving a classic project to the new version (public beta on Team and Enterprise plans) is optional, and it happens one project at a time. When you upgrade, the original is archived, and you can restore it later. The undo has a limit: work done in the new project doesn't move back to the original. So restoring gets you the classic project again without whatever you did after upgrading. Also, any tasks that ran in Claude Desktop stay on that computer after the upgrade.